The encryption key IAM actions on Claude Platform on AWS use the `aws-external-anthropic` prefix and authorize these routes:

| Action | Route |
| --- | --- |
| `RegisterKey` | `POST /v1/organizations/external_keys` |
| `GetKey` | `GET /v1/organizations/external_keys/{id}` |
| `ListKeys` | `GET /v1/organizations/external_keys` |
| `UpdateKey` | `POST /v1/organizations/external_keys/{id}` |
| `DisableKey` | `DELETE /v1/organizations/external_keys/{id}` |

Wherever `{id}` appears, it stands for the ARN of the AWS KMS key, URL-encoded.